Every time Claude Code's PR Steward pushes to a pull request, Code Review can by default run a review that is billed. An organization that wants fewer of those charges should first add GitHub branch rules that demand an approval after each push and, if it uses Claude Approvals, find out whether its policy lets pull requests merge with no human review. These steps matter because a required **Claude Code Review** check passes even on a skipped push, which lets PR Steward's commits merge unreviewed. With those safeguards in place, turn on **Skip reviews of Steward's own pushes**.